**Can I choose what context editing removes?**

*My agent's tool calls have huge arguments as well as huge results. Can both go? And what about Claude's thinking?*

Yes to all of it. Context editing on the Claude API (beta `context-management-2025-06-27`) prunes stale content from a transcript, and `context_management.edits` takes two strategy types. The type `clear_tool_uses_20250919` clears old tool results. It has an optional setting, `clear_tool_inputs: true`, that also clears the parameters of the `tool_use` blocks, which are the arguments Claude sent with each call. The type `clear_thinking_20251015` clears thinking blocks. For your large arguments, use the first strategy with `clear_tool_inputs: true`. Thinking blocks are handled by the second.